A newsroom developer must authenticate Anthropic's calls to a prompt-screening service on a host where installing packages is a chore. For Inference hooks, available only to Claude Enterprise organizations, an AI security server can verify signatures with Python's standard library alone:

```python
import base64
import hashlib
import hmac
import time


def verify(secret: str, headers: dict[str, str], body: bytes) -> bool:
    lowercased = {name.lower(): value for name, value in headers.items()}
    try:
        message_id = lowercased["webhook-id"]
        timestamp = lowercased["webhook-timestamp"]
        signatures = lowercased["webhook-signature"]
        signed_at = int(timestamp)
        key = base64.b64decode(secret.removeprefix("whsec_"), validate=True)
    except (KeyError, ValueError):
        return False
    if abs(time.time() - signed_at) > 300 or not key:
        return False
    payload = f"{message_id}.{timestamp}.".encode() + body
    expected = b"v1," + base64.b64encode(
        hmac.new(key, payload, hashlib.sha256).digest()
    )
    return any(
        hmac.compare_digest(expected, candidate.encode())
        for candidate in signatures.split()
    )
```

It returns `False` for missing headers, an unparseable or stale timestamp, an undecodable secret or an empty key, which would let anyone forge a signature. It compares bytes because `compare_digest` on `str` raises on non-ASCII input. The Standard Webhooks project also publishes verification libraries for most languages.